**Which SDK calls control whether a scheduled agent is on or off? Python, please.**

A scheduled deployment in Claude Managed Agents (beta) starts agent sessions on a cron schedule, and the Python SDK has three lifecycle calls for it. Each takes the deployment's ID:

```python
client.beta.deployments.pause(deployment.id)
client.beta.deployments.unpause(deployment.id)
client.beta.deployments.archive(deployment.id)
```

`pause` suppresses scheduled triggers from that point on. `unpause` picks the schedule up again at its next occurrence. `archive` ends the schedule permanently, and the deployment can no longer be modified afterward.

All three changes emit a webhook event, found under Deployment events among the supported webhook event types. An application that receives those events can respond to a paused, unpaused or archived deployment with no polling loop.